Reading a Claude Managed Agents agent in Terraform, a site reliability engineer finds that the setting governing where the web-fetching tool may get its links is null. He wonders whether this means that the tool cannot fetch anything.

It means the opposite. In the `anthropic_beta_agent` data source of the Anthropic Terraform provider (public beta), the attribute is `url_sources`, found at `tools.agent_toolset_20260401.configs.web_fetch.url_sources`. It says which sources contribute URLs that the tool may fetch. Its description reads: "Null when not set, which allows every source."

His code has two cases to handle. A null value tells him that the setting was not set and that every source is allowed. Otherwise `url_sources` is always in the object form, so he reads its nested attributes to see what each source contributes. The attribute is read-only.